Checking the browser, device and network before a join through Zoom's Meeting SDK or Video SDK, and applying a readiness policy, is work for the `probe-sdk` skill in the partner-built Zoom plugin for Claude. It is used alongside `zoom-meeting-sdk` or `zoom-video-sdk`. The plugin's `zoom-general` skill, in the anthropics/knowledge-work-plugins repository, names this scenario the Probe SDK Preflight Readiness Gate.